**`cwd` patterns cover subdirectories**

A `cwd` pattern, placed under `relevance.signals` in a plugin's `marketplace.json` entry, tells Claude Code which working directories make the plugin worth suggesting. Every such pattern matches the directory it names and also everything beneath that directory. As a result, these three arrays have the same effect, and neither a trailing slash nor `/**` changes what matches:

```json
"cwd": ["infra"]
"cwd": ["infra/"]
"cwd": ["infra/**"]
```